**Q: What network access does a user need to add a GitHub plugin marketplace outside the Code part of Claude Desktop on 3P, and is opening it risky?**

On a device that runs Claude's virtual machine for tasks or for Chat's advanced file analysis, Claude Desktop on third-party (3P) fetches the marketplace and its plugins inside the virtual machine's sandbox, where `allowedEgressHosts` applies. Add the marketplace's host, such as `github.com`, to that key, plus any host that serves plugin files or npm packages, such as `registry.npmjs.org`.

There is a risk. Claude's web fetch and shell commands can also reach the hosts that you add. When many organizations share a host, as with `registry.npmjs.org`, a command can send data to an account outside your organization.